**Compaction summaries are cut off on Claude Opus 5.6**

*Using compaction with a small `max_tokens`. Summaries were complete on Opus 5.5. Now some end abruptly and some are absent. Cause?*

The summaries got longer. For compaction, a beta feature in which the model writes a summary of the conversation, Claude Opus 5.6 produces longer summaries than Claude Opus 5.5. A low `max_tokens` that was enough before can now leave the summary cut off or missing.

Raise the limit so that there is room for the summary. The parameter is `maxTokens` in the Java and PHP SDKs and `MaxTokens` in C# and Go. This difference can affect your application even when the API returns no error, so inspect the summaries themselves when you test the migration.